Three cleanup tickets land on a developer at a city marathon organizer after race weekend: one for a Slack channel, one for a Slack workspace, and one for a Bundle attachment. All are managed through Claude Tag's Terraform resources (the Claude Tag API is in beta, for Claude Enterprise organizations only), and she assumes a destroy means the same thing for each.

The outcomes differ by resource type:

- Destroying `anthropic_beta_claude_tag_slack_channel` removes the channel from Claude Tag along with its sessions and memory, and that can't be undone.
- Destroying `anthropic_beta_claude_tag_slack_workspace` ends Terraform's management, while the workspace keeps its settings.
- Destroying `anthropic_beta_claude_tag_bundle_target`, the resource that attaches a Bundle to a channel or workspace, detaches the Bundle.

The channel ticket deserves the closest review. If that channel should survive, a `removed` block lets Terraform stop managing it without removing it.